A legal team's positions on NDA terms are kept in `~/.claude/plugins/config/claude-for-legal/commercial-legal/CLAUDE.md`, not in the triage instructions, which take no stance on any term. In the same way, when an agreement is rated YELLOW (between GREEN and RED), the flagged items go to a person to decide, and the tool only brings them to the surface. Anthropic lists both limits among the things its nda-review skill does not do, in the commercial-legal plugin of the claude-for-legal repository.